When an agent's skills fail to download inside a container that holds only a session token, the cause is that the skills API accepts the environment key and not that token. The worker records the failure in its log and the session continues without skills. Baking the skill files into the image is one fix, and passing the key into the container, as the `docker/` demo does with weaker isolation, is the other. This trade-off belongs to the docker-memory demo in Anthropic's claude-quickstarts repository.